# Questions and answers on compaction, cache, error and caller types in the Claude beta Messages API

**What does `BetaCompactionConfig` return?**
It compacts the entire conversation and returns a signed `compaction` block with nothing else alongside it. A later request places that block first in `messages`, where it takes the place of the messages it summarizes.

**Can compaction be set to start at a trigger, or be given a pause flag?**
`BetaCompactionConfig` offers neither. Sending the parameter compacts the conversation, and no sampling follows the `compaction` block.

**How many types make up `BetaCacheMissReason`?**
It is a union of six types, which means that a value is one of the six. Among them are `BetaCacheMissToolsChanged`, `BetaCacheMissSystemChanged` and `BetaCacheMissModelChanged`.

**Which error codes are defined for code execution tool results?**
`BetaCodeExecutionToolResultErrorCode` allows four values. They are `"execution_time_exceeded"`, `"too_many_requests"`, `"unavailable"` and `"invalid_tool_input"`.

**How can a program tell who invoked a tool call?**
Tool use blocks such as `BetaComputerCursorPositionToolUseBlock`, which represents a call to the computer toolset's `cursor_position` tool, have a field named `caller` of type `BetaToolUseCaller`. It states which party made the call, either the model directly or a server tool acting on its behalf. The field is optional, so a block may not include it.